**The dynamic web app branch of the webapp-testing decision tree**

For a dynamic web app, the decision tree in Anthropic's webapp-testing skill asks whether the server is already running. If it is not, Claude runs the helper's help command, then uses the helper together with a simplified Playwright script:

```bash
python scripts/with_server.py --help
```

If the server is already running, Claude follows the reconnaissance-then-action pattern, which means inspecting the rendered page to discover selectors before acting on it.